**Sanity-check my math? Claude Managed Agents, Claude Opus 5.6, one hour running, 50,000 input tokens of which 40,000 are cache reads, 15,000 output.**

The total should be $0.428 USD. In Python:

```python
uncached = 10_000 * 4 / 1_000_000           # $0.04
cache_read = 40_000 * 4 * 0.05 / 1_000_000  # $0.008
output = 15_000 * 20 / 1_000_000            # $0.30
runtime = 1.0 * 0.08                        # $0.08
total = uncached + cache_read + output + runtime  # $0.428
```

Input comes to $0.048, compared with $0.20 if all 50,000 tokens were uncached, and the session total falls from $0.58. Be careful when reusing the 0.05 factor: it is the cache read multiplier for Claude Opus 5.6, and other models can differ. Claude Opus 5, for instance, charges $0.50 / MTok for cache reads against $5 / MTok for base input, a factor of 0.1.